**Q: Connected Gmail, Drive, Calendar and Slack. Anything else before I ask for a status report?**

One more check. Connecting Google Drive, Gmail, Google Calendar and Slack to Claude is the first step; the second is making sure each of them is toggled on in the chat bar settings in Claude.ai. With the tools both connected and switched on, Claude can access your email threads, Drive file updates, calendar events and Slack conversations and use them to build the project status report. If you plan to name a particular source in your prompt, such as a Slack channel or a Drive folder, confirm first that the toggle for that tool is on.